**Q: I follow the Korean market fairly closely. How did Anthropic's lead there describe the state of AI adoption when the Claude reseller program was announced?**

KiYoung Choi, Anthropic's Representative Director of Korea, said: "Companies in Korea are moving quickly from testing AI to putting it to work across their businesses." Speaking about the reseller program for the Claude Partner Network, Choi said that the reseller partners know their industries and customers well, and that the program gives them the training and support to help more organizations in Korea adopt Claude with confidence. The Korean launch partners were Samsung SDS, LG CNS, Megazone Cloud and SK AX.